`CLAUDE_CODE_DISABLE_MOUSE_CLICKS` is an environment variable that Claude Code, Anthropic's agentic coding tool for the terminal, added in version 2.1.195. It disables three mouse actions in fullscreen mode: click, drag and hover. Wheel scrolling is kept. The variable came after an earlier change in version 2.1.187, which had added mouse click support to fullscreen select menus such as permission prompts, `/model` and `/config`.